`BetaManagedAgentsUserMessageEventParams` holds a prompt for a Claude Managed Agents session, with its text supplied through `.addTextContent("...")` in the Anthropic Java SDK's beta API. It should be sent only after `streamStreaming(session.id())` has opened the event stream. The reason is the stream's coverage: it delivers events that occur once it is open and nothing from earlier.

```java
try (var stream = client.beta().sessions().events().streamStreaming(session.id())) {
    // the stream is open; now send
    client.beta().sessions().events().send(session.id(), EventSendParams.builder()
        .addEvent(BetaManagedAgentsUserMessageEventParams.builder()
            .addTextContent("Summarize the repo README")
            .build())
        .build());
}
```